**Q: Intercom's long-term picture for human support teams?**

In the Claude customer case study, Intercom envisioned support teams becoming "strategic operators." That role had two parts: the people would enhance the AI systems, and they would focus on the most complex customer needs. Intercom is a customer service platform whose AI agent, Fin, is powered by Claude and automatically resolves customer support queries. The case study presented the strategic operator role as a forward-looking vision, within Intercom's broader effort to reimagine the partnership between AI and human support teams.